Ayesha is configuring an HTTP step in her hospital group's workflow tool, so that a manager's click grants a staff member's pending request for a larger budget. The form has empty rows for headers, and she is unsure where the key goes.

The step calls the Claude API's Approve Spend Limit Increase Request endpoint, a beta organization endpoint at `POST /v1/organizations/spend_limit_increase_requests/{spend_limit_increase_request_id}/approve`. Anthropic's example call for it sends three headers:

```
Authorization: Bearer $ANTHROPIC_API_KEY
anthropic-version: 2026-10-21
Content-Type: application/json
```

`Authorization` carries the API key as a bearer token, with the key's value in place of `$ANTHROPIC_API_KEY`. `anthropic-version` is an optional header for this endpoint, and the example sets it to `2026-10-21`. `Content-Type` declares that the body is JSON. Ayesha fills in those rows and adds a body such as `{"amount": "50000", "period": "monthly"}`.